**I finished the MCP "Build an MCP server" weather tutorial. How do I check that it works?**

Open Claude for Desktop, the MCP host the tutorial connects to, and ask it weather questions in plain language. Two good ones are "What's the weather in Sacramento?" and "What are the active weather alerts in Texas?" Claude for Desktop should respond by calling the tools in your `weather` server, which exposes `get_forecast` and `get_alerts`.

Pick American places when you test. The server gets its data from the US National Weather Service, so queries work only for US locations, and a question about a city elsewhere won't tell you whether your setup is correct. If Claude for Desktop doesn't call the tools for those US questions, start troubleshooting the connection.